**Styling text and spacing in a mod's interface**

Hana builds a small test-results panel for Claude Code as a mod, an add-on that can draw its own interface from `Text` and `Box` elements. Making words bold was her only way of marking a heading, and she wants more control over how headings, file names and numbers look.

Claude Code 2.1.299 (October 14, 2026) added four styling options to a mod's `Text`: `size`, `weight`, `mono` and `tabular`. The same release added named spacing steps to a mod's `Box`, running from `xs` to `xl`, so Hana can pick spacing by name.

The release also deprecated `bold` in favor of `weight`. Hana should move each `Text` that uses `bold` over to `weight`, and use `weight` in anything new that she writes. She can check her installed version with `claude --version`.